**Asking an MCP server for destination suggestions**

To get suggestions for a half-typed value, a Model Context Protocol (MCP) client tells the server which resource template (parameterized URI) is being filled in, which parameter the user is typing, and what has been chosen already. Under protocol version 2026-07-28 these go into `ref` (typed as `ref/resource`), `argument` and `context.arguments` respectively. In the message below, the user selected `JFK` as the origin and entered "Bar" for the destination. The method that carries all three parts is `completion/complete`.

```json
{"jsonrpc": "2.0", "id": 3, "method": "completion/complete", "params": {"ref": {"type": "ref/resource", "uri": "travel://flights/{origin}/{destination}"}, "argument": {"name": "destination", "value": "Bar"}, "context": {"arguments": {"origin": "JFK"}}, "_meta": {"io.modelcontextprotocol/protocolVersion": "2026-07-28", "io.modelcontextprotocol/clientInfo": {"name": "example-client", "version": "1.0.0"}, "io.modelcontextprotocol/clientCapabilities": {"elicitation": {}}}}}
```